Ruben finished his screenplay and no longer needs Claude Pro every day. He still has money left in the balance he bought for working past his limits, and he expects it to come back to his card when he cancels.

It won't. Purchases of Claude usage credits, the pay-as-you-go balance for Pro, Max, and Ultra plans, are non-refundable, including when the subscription is canceled or the account is deleted. Credits already used are never refunded. Exceptions apply where local law requires them or in cases of fraud, and credits bought directly from Anthropic are refunded in certain account changes, such as upgrading to Team in place. If Ruben cancels, his balance stays on his account but can only be used with an active paid plan. If he deletes the account, remaining credits are forfeited.